A researcher studying access to justice in South Korea asks whether AI built for lawyers might also reach ordinary people looking for legal help online.

Anthropic's case study on Law&Company speaks to that. Law&Company, maker of the Claude-powered assistant SuperLawyer, sees AI as key to democratizing legal services in South Korea. Building on SuperLawyer's success, it planned to extend Claude's capabilities across its product suite. The case study names two products: LawTalk, its legal portal with 1.3 million monthly visitors, and Big Case, its comprehensive legal information service. These were plans at the time of the case study rather than completed launches. CEO Bon-hwan Kim said the company believes generative AI within legal professionals' actual workflows "will naturally enhance consumer convenience."